Each key management task for customer-managed encryption keys (CMEK) on Claude Platform on AWS corresponds to IAM actions on the principal you sign in with.

| Task | IAM actions |
| --- | --- |
| Select the AWS KMS key from a list (optional) | `kms:ListKeys` and `kms:DescribeKey` |
| See keys | `aws-external-anthropic:ListKeys` and `aws-external-anthropic:GetKey` |
| Add a key | `aws-external-anthropic:RegisterKey` |

The first row is the only optional one of the three. Viewing needs both of its actions, whereas adding a key takes the single `RegisterKey` action.